The `matter-update` skill in the claude-for-legal litigation-legal plugin describes four of its event types this way. Strategy covers a posture shift, a settlement offer made or received, or an authority update. Risk re-assessment means that severity or likelihood changed. Stakeholder covers a new person looped in or a change of outside counsel. Administrative covers an engagement letter executed, a budget adjusted or a hold refreshed.